**Is a workspace rate limit update atomic?**

Only during validation. The Set Workspace Rate Limits endpoint in Claude Platform's Rate Limits API handles a request's `limits` array in two stages.

First it checks the entire request. One invalid entry, such as a limiter type that can't be set, produces a 400 error and no limit changes, including those in the valid entries.

Once validation passes, it applies the entries one at a time. If one fails at that stage, you receive an error, and the entries ahead of it remain applied without being rolled back. Suppose you send `requests_per_minute` followed by `tokens_per_day` and the second fails to apply: the new `requests_per_minute` stands. Entries set or clear absolute values, so resending the same request is safe. Setting workspace limits isn't available on Claude Platform on AWS.